When Claude's input for a menu-update tool fails a check, a restaurant platform discards the whole conversation and starts over. There is a more direct route while the client still holds the `tool_use` block.

The tool uses `eager_input_streaming: true`, so the Claude API leaves validation to the client. A manual loop holds the block after `finalMessage()` in TypeScript or `get_final_message()` in Python, and so does a raw server-sent events (SSE) client. It skips the tool and returns the raw text as an error result, which lets Claude retry:

```json
{
  "type": "tool_result",
  "tool_use_id": "toolu_01...",
  "is_error": true,
  "content": "{\"INVALID_JSON\": \"<the unparseable input you received>\"}"
}
```

The `INVALID_JSON` wrapper is built with a JSON library, for example `json.dumps({"INVALID_JSON": raw_text})`, and not by string concatenation, so quotes in the bad input are escaped. If the SDK raised before the block completed, the request is re-issued instead.